A solar installer's developer hashes each incoming body to spot repeated deliveries to her Claude prompt screener. She also keeps an `if` chain for differently capitalized header names, because staging and production sit behind different gateways.

Inference hooks, offered only to Claude Enterprise organizations, make both workarounds unnecessary. The `webhook-id` header is unique to the delivery, equals `request_id` in the JSON body, and is meant to be used as the idempotency key, the value that shows whether a delivery was already handled. As for capitalization, Anthropic sends the signature header names in lowercase, but proxies are free to re-case them, so the server must look them up case-insensitively. In Python, one normalization step does it:

```python
lowercased = {name.lower(): value for name, value in headers.items()}
message_id = lowercased["webhook-id"]
timestamp = lowercased["webhook-timestamp"]
signatures = lowercased["webhook-signature"]
```